An open-source counsel spends her day in a terminal with Claude Code. She asks for a visual overview of her findings and wants to know where it will land and whether she has to switch windows to see anything.

The dashboard template in Anthropic's claude-for-legal repository tells Claude to write the same self-contained HTML file used for Cowork and Claude Desktop into the plugin's outputs folder:

```
~/.claude/plugins/config/claude-for-legal/<plugin>/outputs/dashboard-<topic>-<date>.html
```

It then has Claude tell her to open it, with `open <path>` on macOS or otherwise "open in your browser."

Because some users are in a terminal and won't open a browser, the template also calls for a markdown version with Unicode block charts for the summary stats:

```
🔴 ███ 3  🟠 ████████ 8  🟡 ███████████████ 15  🟢 ██████████████ 14
```

That line shows her the shape of the findings without leaving the terminal.